**Q: I've built a few Zoom apps, and my understanding is that I shouldn't assume one broad permission covers all the Accounts calls and should look up scopes call by call. Is that right?**

That's right. The Accounts reference in the Zoom plugin for Claude, a partner-built plugin in Anthropic's repository anthropics/knowledge-work-plugins, notes that Zoom API scope names are defined per operation and frequently use granular scope names. Its advice is to check the Zoom API Hub page for the operation to find the exact scopes before implementation. The reference's own tables for the Accounts and Dashboards tags show method, endpoint, summary and operation ID, with no scope column. If you plan to call `accountSettingsUpdate`, for instance, confirm its scopes on that operation's API Hub page first.